Before comparing several models on a warehouse inventory-reconciliation agent, a developer needs to know which ones can keep the approval step that guards its tool calls. That step is a permission policy in Claude Managed Agents (beta), a setting that controls which tool calls can run. These models support permission policies:

- **Fable:** `claude-fable-5-2`, `claude-fable-5-1`, `claude-fable-5`
- **Mythos:** `claude-mythos-5-2`, `claude-mythos-5-1`, `claude-mythos-5`, `claude-mythos-preview`
- **Opus:** `claude-opus-5-6`, `claude-opus-5-5`, `claude-opus-5`, `claude-opus-4-8`, `claude-opus-4-7`, `claude-opus-4-6`, `claude-opus-4-5-20251101`
- **Sonnet:** `claude-sonnet-5-6`, `claude-sonnet-5-5`, `claude-sonnet-5`, `claude-sonnet-4-6`
- **Haiku:** `claude-haiku-5-5`, `claude-haiku-4-5-20251001`

The developer can pick candidates from any of the five families and pass the exact ID as `model` when creating each agent. Two IDs end in a date, `claude-haiku-4-5-20251001` and `claude-opus-4-5-20251101`.